A line beginning `Failed to uninstall plugin "formatter@my-marketplace":`, paired with exit code `1`, is what Claude Code reports when asked to remove that plugin from a scope where it isn't installed. The quoted part is the ID of the plugin concerned. Since removal applies to one scope at a time and defaults to `user`, check that the `--scope` value (`user`, `project` or `local`) passed to `claude plugin uninstall` is one where the plugin is installed.